**I'm new to Enterprise Frontier Safeguards. Which role puts data into my S3 bucket, and which one gets it back out?**

Two separate IAM roles do this in customer-owned storage on Amazon S3, the part of the Enterprise Frontier Safeguards beta that keeps Sealed Safety Data in a bucket in your own account.

Writing goes through the role whose name ends in `ingest`. Anthropic uses it to put your Sealed Safety Data under the `slab/` and `media/` prefixes, and it may call `kms:GenerateDataKey` and `kms:Decrypt` on the bucket's KMS key.

Reading goes through the role ending in `read`. It can read under, and list, three prefixes: `slab/`, `media/`, and `slab-manifest/`. Its only permission on the KMS key is `kms:Decrypt`.